**What an authorization server must accept on each Claude authorization request**

Each time a user signs in to an OAuth-protected remote MCP server from Claude, the authorization request that reaches the authorization server carries a code challenge. How Claude became a registered OAuth client does not change this, so switching from Dynamic Client Registration to a Client ID Metadata Document, for example, does not remove it. The mechanism is PKCE, defined in RFC 7636, and Claude uses its S256 method: the request includes `code_challenge` and `code_challenge_method=S256`. Developers choosing an authorization server for a connector need one with S256 PKCE support.